**Last I heard, tool approval rules for Claude's hosted agents were something you could only get from the direct Claude API. Still the case?**

No. Permission policies for Claude Managed Agents, which decide whether a tool call runs, is denied or waits for your approval, are offered on the Claude API and on three other platforms: Claude Platform on AWS, Claude Models on Google Cloud (Anthropic managed) and Amazon Bedrock. All four list the feature as beta, and all four cover all models.

Amazon Bedrock has one default worth remembering. When a request there sends an agent toolset or an MCP toolset without a permission policy, the toolset gets `auto`, where the server determines whether to allow, deny or ask. Where `auto` isn't available, it gets `always_ask`, which holds each call for your approval.